Which stream a test case covers decides where it is stored among the accumulator fixtures of anthropics/anthropic-sdk-php, the Anthropic SDK for PHP. Cases for the `/v1/messages` stream go under `ga/`, and cases for the beta stream go under `beta/`. In both directories, a common basename ties the two halves of a case together: one file is `<case>.txt` and its partner is `<case>.json`.